A platform administrator comes across an agent ID she doesn't recognize and wants to know which job created it. So far her approach has been asking around in team chat.

If her services have the Claude SDK's OpenTelemetry tracing exporting to a backend, she can search there. Calls that create a resource put the new ID on their span, the timed record of that request. For Claude Managed Agents, `anthropic.agents.create` carries `gen_ai.agent.id`, and `anthropic.environments.create` carries `anthropic.environment.id`:

```
anthropic.agents.create  [CLIENT  OK  0.16s]
  │ gen_ai.agent.id = agent_01Rn9W7qwgEHGV6cNc9Kmgpx
  │ anthropic.request.id = req_011Cg1Mqad5pkAMgdir3L3mq
```

She filters on the attribute with the unknown ID and looks for the create span, which identifies the request behind the resource and includes its `anthropic.request.id`. The tracing is in beta, so span names and attributes can change between versions.